Changing the default installation setting of a Claude Enterprise plugin marketplace alters the organization-wide value of every plugin that inherits it, however many there are, yet the Compliance API Activity Feed logs exactly one event: `marketplace_updated`. No entries are written for the individual plugins. Access changes made on a specific plugin behave differently, since setting or removing its installation setting emits `plugin_installation_preference_updated`. Tracking who can use plugins therefore requires watching both events.